**Pull request: base64 image blocks for the recipe-card reader**

*Why.* The reader sends photos of handwritten recipe cards to Claude's vision feature. On the Claude API it used `"type": "file"` sources (Files API uploads) and some `"type": "url"` sources (hosted images). It now has to run on Amazon Bedrock and on Claude Models on Google Cloud (Google managed). Those platforms, and Amazon Bedrock (bedrock-runtime), accept only `"type": "base64"`.

*Change.* This Python helper builds the `content` list for the user message:

```python
import base64

def card_content(path):
    with open(path, "rb") as f:
        encoded = base64.b64encode(f.read()).decode("ascii")
    return [
        {
            "type": "image",
            "source": {
                "type": "base64",
                "media_type": "image/jpeg",
                "data": encoded,
            },
        },
        {"type": "text", "text": "Transcribe this recipe card."},
    ]
```

*Points for reviewers.*

- The image now travels in the request body under `data`, with `media_type` naming its format.
- Both Bedrock platforms limit an image to 5 MB, measured on the base64-encoded form, so a size check must look at `encoded`.
- All three base64-only platforms allow a smaller request size, which needs attention if several cards share one request.
- The instruction used to come first and now follows the image. Image-then-text is the preferred order for supported models, including `claude-sonnet-4-6`, and it mirrors the benefit of placing long documents ahead of a query. The old order was acceptable, because images after or between text still perform well.

*Model.* The reader uses `claude-sonnet-4-6`, which supports vision. The other 4.x models with vision support are claude-opus-4-8, claude-opus-4-7, claude-opus-4-6, claude-opus-4-5-20251101 and claude-haiku-4-5-20251001.